While building a remote music-lesson app, a computer science student wants camera and microphone controls ready as early as possible. His draft asks for the media object right after initializing, before the user enters the session. A classmate reviewing the code asks whether the sequence matters.

It does. The framework-integrations guide in the Zoom plugin, a partner-built plugin in Anthropic's knowledge-work-plugins repository, tells Zoom Video SDK web apps in any framework to always follow one order: create the client, initialize it, join the session, and then get the media stream.

```typescript
// Always follow this order:
const client = ZoomVideo.createClient();
await client.init(...);
await client.join(...);
const stream = client.getMediaStream(); // ONLY after join()
```

The stream is the object that the guide's examples use for calls such as `startVideo()` and `muteAudio()`. The student should move `getMediaStream()` below the awaited `join()` call, because the guide allows it only after `join()`.